A session transcript that stays stored until you delete it is the expected behavior in Claude Managed Agents (beta), where sessions are stateful resources. Teams checking for zero data retention, abbreviated ZDR, will find the feature marked as not eligible. The only case outside that rule is self-hosted Managed Agents under Legacy ZDR, an arrangement in which the customer runs the entire Managed Agents service.